**Q: Coming from Google Cloud, I expected a metadata URL to query for my identity token. What's the Okta equivalent for Claude API federation?**

Okta has none. AWS, Google Cloud and Kubernetes are platform-native providers: they make a token available inside the workload's runtime through a projected file or a local metadata endpoint. With Okta, fetching the token is your workload's job. For Workload Identity Federation (WIF), the workload calls the `/v1/token` endpoint of your Okta custom authorization server using the `client_credentials` grant, receives a signed JSON Web Token (JWT), and passes that JWT to the Anthropic SDK as the identity token. The JWT is then exchanged with Anthropic for a short-lived access token. In the Python SDK, the option that receives it is `identity_token_provider`.